**Cost of batch requests that never reached the model**

*If I stop a Message Batch halfway, or it runs out of time, am I charged for the leftovers?*

No. Claude's Message Batches API has a result type for each of those cases, and neither is billed.

A request gets `canceled` when a user canceled the batch before that request could be sent to the model. It gets `expired` when the batch reached its 24-hour expiration before that request could be sent to the model. The trigger differs, a user action versus the time limit, but in both cases the model never received the request.

A canceled batch might still contain partial results for requests processed before the cancellation, so read its results once `processing_status` is `ended`.